**A teammate told me every Claude model on Google-managed Google Cloud and Anthropic-hosted Foundry thinks between tool calls out of the box. True?**

Not for two of them. Interleaved thinking, where Claude reasons over a tool result before it acts again, is on by default in the Messages API as part of adaptive thinking. Claude Opus 4.5 and Claude Haiku 4.5 are the exception on both Claude Models on Google Cloud (Google managed) and Microsoft Foundry (hosted on Anthropic): for that pair the Messages API status is beta. They interleave only if you use extended thinking, which is deprecated, together with the beta, whose header is `interleaved-thinking-2025-05-14`.